**I pressed `←` to background a Claude Code session, pulled my queued messages back with `Up`, and the text vanished. Was it sent? Can I recover it?**

It wasn't sent, and you can get it back. Timing decides the outcome. Taking text back while `←` is still waiting cancels the switch to the background and leaves the text in the input box. Taking it back at the very moment the session moves makes it disappear along with the foreground screen.

Every message you took back is stored as a separate command history entry. Reopen the session, make sure the prompt is empty and nothing is queued, and press `Up` to recover one.